**Telling two 403 responses apart**

Chidi's offboarding script tries to switch off an API key and gets HTTP 403. His error handler logs only the status number, so he cannot tell one refusal from another.

The Claude API's beta Disable API Key endpoint (`POST /v1/organizations/api_keys/{api_key_id}/disable`) has two specific error codes, and both arrive with HTTP status 403:

- `api_key_requester_unconfirmed`
- `sandbox_egress_restricted`

Because the status is identical, the distinguishing value sits in the response body, at `error.details.error_code`. Chidi updates his handler to parse the body, read that field and log it next to the status, so each failure is recorded under its own code.

He also keeps a fallback branch. Like any method of the Claude API, this endpoint can return the general HTTP errors in addition to these two codes.